**Q: I'm a new Owner on our Claude Enterprise account. Can someone walk me through choosing who gets human support from Anthropic?**

You do this with the Support contacts setting, which Primary Owners and Owners can configure. First confirm that the groups you plan to designate already exist in organization settings. Then follow these steps there:

1. Find the Support contacts section and toggle the feature on.
2. Select the groups whose members should receive human support.
3. Check or uncheck Always include Admins and Owners to control whether your organization's Admins and Owners can reach human support.
4. Save your changes.

Everyone you haven't included gets AI support, which handles most questions instantly.